**Welcome note for a new engineer: how our Claude Managed Agents setup is split**

Before you touch the repository, learn two terms. In Claude Managed Agents, an *agent* is a stored configuration (model, system prompt, tools), and a *session* is one stateful interaction with that agent. An *environment* is the template from which a session's container is provisioned.

You will find our agents and environments in version-controlled files, and our sessions in application code. Agents and environments change rarely, so they form the control plane, which the `ant` CLI manages. We sync the files with `ant apply`, sometimes by hand and usually from CI. Sessions come and go with traffic. They are the data plane, and the application drives them through the SDK.

When someone asks you to reword a system prompt, edit the file and sync it. Files plus `ant apply` are the preferred route for anything a person maintains. The SDK's `agents.create()` is the in-code equivalent, and it is the right tool when a program has to provision agents itself.

Think of the agent as a resource that outlives any run. It is persisted and versioned, so a change is an update in place, never a fresh copy. It also has to exist first, because a session references its agent by ID and cannot start without one.

That gives the work two phases. Setup happens once: create the agent and keep its `agent_id` in config, an environment variable or a database. Runtime happens on every invocation and only opens a session, in the form `sessions.create(agent={type:..., id: ID})`. In the Python SDK, the session call can also take the stored ID directly:

```python
session = client.beta.sessions.create(
    agent=AGENT_ID,
    environment_id=ENVIRONMENT_ID,
)
```